Getting a stalled Claude Managed Agents session working again, once a previously accepted web tool setting has turned invalid, means repairing two places. The existing session is corrected by updating its tools, and future sessions are covered by making the matching change on the agent. With the configuration for `web_fetch` or `web_search` repaired, the session still needs fresh input, which is a new `user.message`. This sequence is the remedy when the session has emitted `session.error` on initializing the tool and gone `idle`.